Nadia, a firmware developer, can't find two old Code sessions after Claude Desktop moved from the cloud provider to Claude Enterprise. One of them ran on an SSH host. Her administrator opens `history-import-status.json`, the per-user status file from Claude Desktop 4.16336.0 and later, sees an empty `gaps` field, and concludes that everything arrived.

That conclusion is too strong. `gaps` lists steps that found something and couldn't migrate all of it, but two kinds of work never appear there:

- Code sessions that Claude doesn't offer to migrate, such as those in untrusted folders, or those on an SSH host whose matching folder on this computer isn't trusted.
- Chats that a user starts with the cloud provider after the migration.

Only Code sessions in folders that Claude Code on this computer trusts migrate automatically, so the administrator should check whether Nadia's folders were trusted.